**Weird one: after Claude Code ran Bazel on my Mac, my own builds couldn't reach the network anymore. What happened?**

The likely cause is a leftover Bazel server. When Claude runs Bazel inside Claude Code's macOS sandbox, it starts a Bazel server there, and if that server is left running it keeps your own builds offline. Shutting that server down removes the cause.

Claude Code 2.1.359 (January 5, 2027) improved sandboxed Bazel on macOS by telling Claude to shut down the server it starts. Check `claude --version` to see whether you have that release. If your builds go offline after a sandboxed session anyway, look for a Bazel server that Claude started and that is still running.